`client.beta.memory_stores.memories.delete` takes a memory's `mem_...` ID plus the ID of its store and deletes that memory from the host side. Memory stores are a public beta feature of Claude Managed Agents: workspace-scoped collections of small text files that persist across sessions. In the Python SDK:

```python
client.beta.memory_stores.memories.delete(mem.id, memory_store_id=store.id)
```

Supplying `expected_content_sha256` turns the call into a conditional delete that depends on the memory's content hash. The SDK sets the `agent-memory-2026-07-22` beta header automatically on this call.